A tasting-notes writer for craft breweries calls Claude Models on Google Cloud (Google managed) from two projects, one for the web app and one for a label designer. The developer connected the first project to Anthropic and considers the per-brewery tracking finished.

It isn't finished if both projects send IDs. User profiles attribute requests to end customers, and every Google Cloud project that sends user profile IDs must be linked to the organization that creates the profiles. After linking, the developer tells the Anthropic account team which projects were linked.

One check comes earlier if the company offers zero data retention (ZDR) to end customers. Before linking a project for breweries that aren't eligible for ZDR, the developer should look at how to keep ZDR off that Google Cloud project, and plan the traffic separation with the account team. A linked project can't be unlinked by the developer.